**My understanding is that the claude-cookbooks content moderation eval doesn't have Claude produce the rules for every domain, and that one ruleset was written by hand. Is that right?**

Yes. The cookbook, "Content policy enforcement with Claude", is about turning a written content policy into rules that a program can enforce, and its evaluation covers three domains. The ad_creatives domain uses a hand-written ruleset, kept in `data/ad_creatives/rules.golden.json`. The other two domains are compiled by Claude the first time the evaluation runs, and the compiled output is cached under `evaluation/compiled/`. So the split is one domain with hand-written rules and two domains with Claude-compiled, cached rules.